**Q: I want a custom check on one input field of my MCP tool. As I recall, the mcp-builder example puts `@field_validator` above `@classmethod`. Is that right?**

Yes, that is the order used in the complete example of Anthropic's mcp-builder Python guide (anthropics/skills repository). Inside the Pydantic model `UserSearchInput`, `@field_validator('query')` is stacked on top of `@classmethod`:

```python
@field_validator('query')
@classmethod
def validate_query(cls, v: str) -> str:
    if not v.strip():
        raise ValueError("Query cannot be empty or whitespace only")
    return v.strip()
```

The method receives the field's value as `v`. When `v.strip()` is empty, meaning the search string is blank or holds only whitespace, it raises `ValueError("Query cannot be empty or whitespace only")`. In every other case it returns the stripped string. `field_validator` is imported from `pydantic`.